**Q: I've got the big block of text from my old AI service. Once I paste it into Claude, it gets saved exactly as is, correct?**

Not quite. In Claude's memory import flow, you paste the exported text into the text box and click "Add to memory." Claude then extracts key information from it and stores that as individual memory entries. In the new memory experience, you can review those entries in the memory panel. That review is worth doing, because memory imports are experimental and still in active development, and Claude may not always successfully incorporate imported memories. Claude's memory also focuses on work-related topics, so personal details unrelated to work may not be retained.